**Keeping the CA key out of an MCP tunnel deployment**

When the certificate authority (CA) key must stay outside a Claude Enterprise MCP tunnel's Docker Compose stack, the proxy receives only a certificate and its key:

```bash
sudo install -m 0600 -o 65532 -g 65532 /path/to/tls.crt /path/to/tls.key data/
```

Both files come straight from a self-signed root CA, which you add to the tunnel with an Owner. The certificate names either every route hostname, like `docs.abc123.tunnel.anthropic.com`, or the wildcard `*.<your-tunnel-domain>`. Before copying, confirm that it passes the certificate check and remove the `setup` service from `docker-compose.yaml`. The option is called "Your own server certificate".